**Q: We're a small company and never wrote an official brand guide. What does the Brand Voice plugin's discovery do in that case?**

It changes how it scores. The discover-brand skill in Tribe AI's Brand Voice plugin for Claude Cowork switches to adaptive scoring when Phase 2 triage produces zero AUTHORITATIVE sources, meaning no official, approved brand documentation was found. The reasoning is that conversational sources (such as call transcripts) and operational sources (such as templates and playbooks) are then the primary brand evidence.

The skill also tells Claude to flag the change in the discovery report with this wording: "No formal brand guidelines found — scoring adapted to weight conversational and operational sources higher". If triage finds even one AUTHORITATIVE source, the condition for adaptive scoring isn't met.